An unexplained `AnthropicError` shows up now and then in a TypeScript real-estate listing builder. It comes from `client.messages.parse()`, the Claude SDK helper used with structured outputs, and nothing in the message says why the response ended.

One cause is `schema_enforcement_failed`, a stop reason that models later than Claude 5.5 can return when output doesn't match the schema. If the JSON is cut short at that stop, `client.messages.parse()` raises `AnthropicError` in TypeScript and `pydantic.ValidationError` in Python. A stream helper with an output format raises the same error. The error doesn't name the stop reason.

There are two ways to handle it. The developer can catch the error around the helper call. Or the code can call `client.messages.create()`, read `stop_reason` itself, and parse the JSON only when the value is `end_turn`. The SDK doesn't retry this request, so resending belongs to the app.